**Q: Someone told me a connector's name is frozen once it's live in the Claude directory. True?**

That's mistaken. The display name of a published remote MCP server in the Claude connector directory can be changed from its submission detail page in the dashboard at claude.ai/directory/manage.

Two cautions apply. Renaming a published server affects the people already using it, and the change requires re-review, so it shows as pending until a reviewer approves it. What is actually frozen is the URL slug, which becomes permanent at publication because it sets your listing URL. A new display name therefore won't come with a new listing address.